**Claude in Chrome: unreachable-browser message in cloud sessions**

Claude in Chrome shows a message in cloud sessions when the browser can't be reached. Claude Code 2.1.293 (October 7, 2026) improved that message for people who belong to more than one organization. For them, the text was changed to say that the extension must be signed in to the same organization, and to explain how to change which one it is signed in to.